Claude Tag, which makes Claude a member of Slack channels under its own identity, handles more than incidents in Anthropic's AI-native SDLC playbook (August 21, 2026). Tagged on a ticket over MCP or asked in the channel, Claude triages the work the same way it triages an incident. A small, well-bounded fix arrives as a PR through the review gate. Anything larger is written up as `intent.md`, the structured planning document for Stage 1: Plan, and at that point the loop starts feeding itself.